**Is the quota on scheduled Claude agent deployments counted per agent? We were going to spread jobs over more agents to stay under it.**

Spreading them out won't help, because the limit applies to the organization. Claude Managed Agents (beta) supports a maximum of 1,000 scheduled deployments for each organization. A scheduled deployment is the resource that starts an agent's sessions on a cron schedule, and your organization's deployments count toward that one total however many agents they use. If your plans call for more than 1,000, contact Anthropic support.